# How to narrow down a misbehaving Claude Code session

These steps use diagnostic features that Claude Code, Anthropic's terminal coding tool, added between versions 2.1.166 and 2.1.172.

1. **Rule out your customizations.** Version 2.1.169 added a troubleshooting flag that starts Claude Code with CLAUDE.md, plugins, skills, hooks and MCP servers all disabled:

   ```bash
   claude --safe-mode
   ```

   The environment variable `CLAUDE_CODE_SAFE_MODE` is the counterpart to the flag.

2. **On Amazon Bedrock, check the region.** From 2.1.172, an unset `AWS_REGION` makes Claude Code read the AWS region from the config files in `~/.aws`, which matches AWS SDK precedence. Run `/status` to see where the region came from.

3. **Look for a settings validation error.** If remote-managed settings contain an invalid entry, 2.1.169 and later surface the error and still apply the valid policies. Earlier versions silently dropped the entire payload.

4. **Read the CLAUDE.md warning in context.** The point at which "CLAUDE.md is too long" appears has scaled with the model's context window since 2.1.169.

5. **Sort API errors by type.** Since 2.1.166, when the API rejects a turn with an unexpected non-retryable error, Claude Code retries that turn once on the fallback model. Four kinds of error still surface immediately: auth, rate-limit, request-size and transport errors. Fallback models are configured with the `fallbackModel` setting, which takes up to three and tries them in order when the primary model is overloaded or unavailable. The `--fallback-model` flag has applied to interactive sessions since the same release.